Get a Model, the beta endpoint that retrieves one model, is reached on Claude Platform on AWS through a regional `aws-external-anthropic` host. The curl call uses `--aws-sigv4` with AWS credentials:

```bash
curl https://aws-external-anthropic.$AWS_REGION.api.aws/v1/models/$MODEL_ID \
    -H 'anthropic-version: 2026-10-21' \
    --aws-sigv4 "aws:amz:$AWS_REGION:aws-external-anthropic" \
    --user "$AWS_ACCESS_KEY_ID:$AWS_SECRET_ACCESS_KEY" \
    -H "x-amz-security-token: $AWS_SESSION_TOKEN" \
    -H "anthropic-workspace-id: $ANTHROPIC_AWS_WORKSPACE_ID"
```

`$AWS_REGION` appears in both the hostname and the `--aws-sigv4` value. The session token goes in `x-amz-security-token`, and the workspace ID goes in `anthropic-workspace-id`.